The "Custom Meeting UI (Web)" guide in the Zoom plugin for Claude lists common failure points for custom web interfaces around a real Zoom meeting. Apart from the password field name (`password`, not `passWord`), there are four. One is taking the wrong route by using the Video SDK instead of Meeting SDK Component View. Another is missing backend signature generation. A third is missing OBF/ZAK requirements for meetings outside the app account. The last is missing SharedArrayBuffer headers when higher-end web meeting features are expected.